**External Storage becomes permanent after first use**

External Storage is Anthropic's record of a customer-owned bucket in the Admin API, and the Claude Console calls it a storage destination. In Enterprise Frontier Safeguards (beta), it can't be deleted after the first successful attach request, or after a workspace is saved or created in the Console with the Google Cloud Storage bucket selected. From that point, no other Anthropic organization can use the bucket for customer-owned storage. Check beforehand that the Console organization, or the API key or token, belongs to the organization whose workspaces will use the bucket.